**Enabling suggestions from an org marketplace on GitHub**

An administrator whose organization keeps its plugin marketplace in the GitHub repository `your-org/your-marketplace` needs Claude Code to know two things: where the marketplace comes from, and that its plugins may be suggested to users. The first is declared under `extraKnownMarketplaces` and the second under `pluginSuggestionMarketplaces`, with one marketplace name used in both places. Both keys go in `managed-settings.json`:

```json
{ "extraKnownMarketplaces": { "your-marketplace": { "source": { "source": "github", "repo": "your-org/your-marketplace" } } }, "pluginSuggestionMarketplaces": ["your-marketplace"] }
```